**Keeping a denied file unreadable inside an allowed region**

Suppose Claude Code's sandbox on macOS allows reads in some region, and a file there also matches a deny pattern such as `**/.env`. As of Claude Code 2.1.236 the denial wins. Giving the file a new name does not get around it, and when the pattern matches a directory, whatever is inside is covered as well. These patterns are the sandbox's wildcard read-deny rules.